`LevelFormat.BULLET` is the constant that the resume-generator demo's `docx-js.md` tutorial (anthropics/claude-agent-sdk-demos) requires for bullets in the `docx` JavaScript library. It belongs in a numbering configuration together with `text: "•"`; the string "bullet" and typed unicode bullet symbols are both ruled out. Each configuration entry has a `reference` name that defines an independent list. Reusing a reference continues the numbering, and a different one restarts at 1, so every separate numbered part needs its own name.

```javascript
numbering: {
  config: [
    { reference: "bullet-list",
      levels: [{ level: 0, format: LevelFormat.BULLET, text: "•", alignment: AlignmentType.LEFT,
        style: { paragraph: { indent: { left: 720, hanging: 360 } } } }] }
  ]
}
```